**I'm new to this, so apologies if it's obvious. Is the Helix GenoSphere plugin for Claude only about genes, or can I look up things like a disease or a medication too?**

It goes beyond genes. The Helix GenoSphere plugin for Claude lets you search standardized medical vocabularies covering three kinds of entries: conditions, drugs and labs. For any concept, such as a condition, a drug or a lab, you can then obtain a privacy-protected patient count. This clinical side sits alongside the genomic queries because the Helix GenoSphere™ dataset, as its Claude marketplace listing describes it, links exome-sequenced participants to longitudinal electronic health record data.